An MCP maintainer group that discusses or decides something in a channel of its own choosing still has a duty afterwards: the decision and its supporting discussion have to be recorded and made transparently available in one common place. For the Model Context Protocol (MCP) project, that place is the Discord server shared by all maintainers, found at https://discord.gg/modelcontextprotocol.